`types`, `order`, and `limit` are spelled differently depending on the client that lists session events in Claude Managed Agents (beta).

| Parameter | curl | CLI | C# and Go |
| --- | --- | --- | --- |
| `types` | `types[]` | `--type` | `Types` |
| `order` | `order` | `--order` | `Order` |
| `limit` | `limit` | `--max-items` | `Limit` |

In the CLI, the type flag is singular, and the flag for `limit` has an entirely different name. In curl, only `types` changes form, gaining square brackets.